**Q: Going live with Claude Opus 5.5 next week. What value does production get for the thinking mismatch option, and do I have to write it out?**

Write it out. The field is `prefix_mismatch_behavior`, part of preserved thinking on the Claude API. Each `thinking` block's `signature` records the `system` prompt, `tools` and earlier messages, and the field decides what happens when a replayed conversation no longer matches that record. Production gets one of two values: `"error"`, which fails the request, or `"drop_block"`, a stopgap that discards the reasoning after the edit and keeps serving. Set your choice explicitly, under the header that enables the field. Do not run `"error"` in production while a known cause of mismatches is still unfixed.